Running fewer subagents in parallel reduces concurrency in Claude Code, and high-volume scripted runs can move to a smaller model through `/model`. Your provider console shows which limits are active, and you can request a higher tier if those limits are too low for the work. These are the remedies for a provider, gateway, or proxy limiting your requests, which Claude Code reports as `Request rejected (429)`.